Overshooting is the risk that decides which Claude API cost changes wait until the end. Adjusting budgets, adjusting effort, picking a different model or adopting a multi-model architecture each alters what the model is able to do, and going too far on any of them gives up quality. Quality-neutral levers like prompt caching and batch processing carry no such loss, so they come earlier. The four capability-changing levers are called tradeoffs.